Is the extractor bad, or is the test harness? A hardware wholesaler's developer sees mediocre marks for a Claude-powered tool that pulls part numbers out of contractor emails, and she cannot tell which piece to blame.

Two control inputs answer that, and the Claude API skill's eval-building workflow puts them in the minimum audit before the first paid call. Both go through the whole runner plus grader:

- The oracle is the reference answers, or an input that must pass. It should score roughly 100%.
- The null is empty output or a constant answer. It should score roughly 0%.

She submits the known-correct part numbers as the oracle, then one fixed part number for every email as the null. An oracle well under 100% or a null well over 0% points to a fault in the eval itself.